**Version and beta values on a destination workspace request**

A request for a telemetry destination's workspace list on the Claude API may carry a version string such as `2026-10-21`, and it may carry an array of `AnthropicBeta` values. Neither is marked as required. The string goes in the `anthropic-version` header, while the array belongs in `anthropic-beta`. These are the two optional headers accepted by List Telemetry Destination Workspaces, a beta organization endpoint.